**Do Owners hear about it when another admin changes sensitive settings?**

*Several of us have access to the Enterprise Admin Console for Claude Desktop 3P. If a colleague repoints where the apps connect, would I find out without checking the console myself? I'm an Owner.*

You would. Owners get an email alert whenever a setting change affects where users' Claude Desktop apps connect, where they sign in, or what can run on their devices. The alert identifies the administrator responsible for the change.

Permission policies, the per-group settings in the console, are covered too: adding one, removing one, or changing their order triggers the same email to Owners.